**Denying reads also blocks edits and writes in Claude Code**

Claude must be able to read back whatever it changes with Edit or Write. For that reason, from v2.1.228 on, Claude Code rejects both tools on any path matched by a `Read` deny rule, without touching the file, even when the call would only create a new file at that path. NotebookEdit is the exception and stays outside such rules. The refusal begins "File is covered by a Read deny rule in your permission settings" and closes with `and cannot be edited` for Edit or `and cannot be written` for Write.